**Which SSM permissions does the long-horizon coding agent demo need?**

Four actions, scoped to the parameters under `claude-code/`. LEARNINGS.md in `anthropics/riv2025-long-horizon-coding-agent-demo` found that the CDK-generated policies lacked `ssm:PutParameter`, so session state was never written to SSM. Its fix is this inline policy:

```json
{
  "Version": "2012-10-17",
  "Statement": [{
    "Effect": "Allow",
    "Action": [
      "ssm:PutParameter",
      "ssm:GetParameter",
      "ssm:GetParameters",
      "ssm:DeleteParameter"
    ],
    "Resource": "arn:aws:ssm:<REGION>:<ACCOUNT_ID>:parameter/claude-code/*"
  }]
}
```

Fill in `<REGION>` with your target AWS region and `<ACCOUNT_ID>` with your 12-digit account number. The resource pattern covers `/claude-code/session-id` and `/claude-code/current-issue`, the two parameters that `store_session_state_ssm()` in `bedrock_entrypoint.py` had failed to write.